When a user brings up their chatbot, live support, WhatsApp business messaging or Palmate itself, the Palmate plugin for Claude has a skill meant for that moment. Examples of the work covered include reading or analysing a bot's conversations, statistics and reports, and dealing with WhatsApp templates and contact lists. These triggers come from the description of the skill, which is named `palmate`.